**Asked Claude for a cooking timer or an alarm and nothing was set**

A request for a workout timer, a cooking timer or a morning alarm sometimes produces no result on an Android phone. Two places deserve a look. One is "Do Not Disturb," whose settings may be blocking alarms. The other is the Clock app, which should be enabled on the device and updated to its current version. These two checks are the troubleshooting steps for alarm and timer creation in Claude for Android.